New to his job as operations manager at a yoga studio chain, Jun wants to look at what has already been set up for the company's website policies before he changes anything. He wonders which kinds of information Claude can fetch for him.

The company's policies are kept with iubenda, and the iubenda plugin for Claude has a set of retrieval tools whose names start with `get_`. One of them is the scan tool `get_scan`. The other eight are:

```
get_site
get_user
get_pricing_package
get_privacy_cookie_policy
get_terms_conditions
get_cookie_solution
get_pcp_service
get_site_pcp_service
```

Counting `get_scan`, that makes nine retrieval tools. Jun doesn't need to memorize them, since the plugin is used by asking Claude, but the names show him what to ask about, such as the site, the terms and conditions, or the pricing package.